**Preferences that teammates shouldn't have to set again**

Felix looks after developer tooling for a small agency. His Claude Code mod, a plugin that draws a pane, lets colleagues pick a sort order and keeps a history of entries. People expect both to be there next week, and he had considered asking them to re-enter their choices each session.

`$.store` is the storage meant for settings, history, and anything a user expects to find next time. A value there stays until one of two things happens: the mod deletes it, or no session reads or writes the store for the period set by `cleanupPeriodDays`.

One exception matters. In an Anthropic-hosted cloud session, values can be missing sooner, so Felix gives every read a default:

```javascript
await $.store.set('sort', 'newest')
const sort = (await $.store.get('sort')) ?? 'newest'
```